Tomás builds dashboards for a customer support team. The team lead has asked for two panels: one showing the Zoom co-browsing sessions happening now, and another showing those that have already taken place.

The Zoom Cobrowse SDK API has a separate endpoint for each, as listed in the Cobrowse SDK API reference of the partner-built Zoom plugin in Anthropic's knowledge-work-plugins repository. Live sessions come from the first request below and past sessions from the second, both relative to the base URL `https://api.zoom.us/v2`:

```
GET /cobrowsesdk/live_sessions
GET /cobrowsesdk/past_sessions
```

Each operation also has an operation ID, its name in the endpoint table. The live listing is `Listlivesessions`, and the past listing is `Listpastsession`. Tomás should copy the second ID carefully, because it ends in the singular "session" although its path is plural.